Dr. Peter McCaffrey of the University of Texas Medical Branch (UTMB) chairs AI work across all University of Texas (UT) System health institutions. The UT System, which works with Qualified Health on Claude-powered patient identification, views itself as responsible for all Texans across the state's geographic, medical, and socioeconomic diversity. McCaffrey said, "Being able to scale that intelligence, that clinical reasoning, to everyone, everywhere is a really inherent social good."